**Which Foundry SDK version brought client middleware**

A TypeScript project that wants to use middleware with its Anthropic Foundry SDK client depends on a feature that arrived on 2026-06-05. The release from that date was version 0.3.0, whose notes recorded the client change as "add support for middleware". A project still on version 0.2.0, the release that added the SDK on 2025-11-18, predates that support.